**Code review: a certificate renewal script that does too much**

Context: an MCP tunnel on Claude Platform (research preview), installed with the Anthropic Helm chart without programmatic access. That mode has no renewal CronJob, so a colleague scripted the task. The draft begins and ends like this:

```bash
openssl req -x509 -newkey rsa:2048 -nodes \
  -keyout data/ca.key -out data/ca.crt \
  -days 3650 -subj "/CN=mcp-tunnel-ca"
# ...sign server certificate, update Secret...
kubectl -n mcp-tunnel rollout restart deploy/mcp-tunnel
```

**Comment 1 (blocking): remove the first command.** It overwrites the certificate authority (CA) whose `data/ca.crt` was registered in the Claude Console at install. Renewal reuses the existing CA.

**Comment 2: remove the restart.** The tunnel's proxy hot-reloads its certificate from the Secret mount, whether renewal was manual or automatic. The rollout restart belongs to a different procedure: applying a manually rotated tunnel token after `mcp-tunnel-token` has been updated.

**Comment 3: state the working directory.** The paths assume the `mcp-tunnel/` directory kept from install.

Revised script:

```bash
export TUNNEL_DOMAIN=YOUR_TUNNEL_DOMAIN_HERE
openssl req -new -key data/tls.key -out /tmp/server.csr \
  -subj "/CN=${TUNNEL_DOMAIN}"
openssl x509 -req -in /tmp/server.csr \
  -CA data/ca.crt -CAkey data/ca.key -CAcreateserial \
  -out data/tls.crt -days 90 -extfile data/tls.ext

kubectl -n mcp-tunnel create secret generic mcp-tunnel-cert \
  --from-file=tls.crt=data/tls.crt --from-file=tls.key=data/tls.key \
  --dry-run=client -o yaml | kubectl apply -f -
```

**Comment 4: add a check afterwards.** Confirming renewal is our responsibility. As an end-to-end test from Anthropic's side, use `https://<route>.<your-tunnel-domain>/<path>` in a Messages API request or a Managed Agent session. Take `<route>` from the keys under `gateway.config.routes` and `<path>` from the upstream MCP server; the sample server answers at `https://echo.<your-tunnel-domain>/mcp`.